During testing of a podcast-transcript Q&A tool, a developer notices a pattern. She sends a question about an episode, gets coffee, returns a quarter of an hour later, and the long transcript is treated as new. She suspects a bug in her TypeScript code.

The code is behaving normally. A Claude API prompt cache entry created with `cache_control: { type: "ephemeral" }` has a default time-to-live (TTL, how long the entry lasts) of 5 minutes, and her break outlasts it.

```typescript
system: [
  {
    type: "text",
    text: transcript,
    cache_control: { type: "ephemeral" }, // default TTL is 5 minutes
  },
],
```

For listeners who ask in quick succession, the default fits. If longer pauses are typical, an explicit `ttl: "1h"` inside that `cache_control` object extends the lifetime to one hour.